The Sources block is part of the draft AI usage policy produced by the policy-starter skill, which belongs to the ai-governance-legal plugin in Anthropic's claude-for-legal GitHub repository. The skill tells Claude to place it at the top of the draft, under the header. It is a table of the model policies, guidance and regulations the draft drew from, with four columns: Source, URL, Accessed and What the draft took from it. One template row pairs ABA Formal Op. 512 with "Disclosure and competence framing."